**I got an email saying I've been invited to a Claude artifact. I've never done this. What do I click?**

The email from Claude shows the address of the person who invited you and what access you'll have. From there:

1. Click "View invitation."
2. Sign in to Claude in a web browser, using the address the invitation was sent to.
3. Click "Accept and open."

You need a Claude account with that same address, so create one first if you don't have it. To come back to the artifact later, open the link in the invitation email again or bookmark the artifact. Email invitations to artifacts are a beta feature.